**Example values in a List Work Items response**

The example response of List Work Items, the Claude API's beta endpoint at `GET /v1/environments/{environment_id}/work`, contains one work item. Its `type` is `"work"` and its `state` is `"queued"`. Its `metadata` object holds a key with a string value, and its nested `data` object holds an `id` and `type: "session"`. This excerpt leaves out the item's other fields:

```json
{
  "data": { "id": "id", "type": "session" },
  "metadata": { "foo": "string" },
  "state": "queued",
  "type": "work"
}
```